A programmer volunteering for a community choir is writing a Zoom app for online rehearsals. It should display the rehearsal's topic, list who is present, offer the link for latecomers and show whether a recording is running.

The Context APIs of the Zoom Apps SDK (`@zoom/appssdk`) supply each piece through a separate method, as listed in the API reference of the Zoom plugin for Claude:

```javascript
const context = await zoomSdk.getMeetingContext();
// { meetingID, meetingTopic, meetingStatus }
const { meetingUUID } = await zoomSdk.getMeetingUUID();
const { joinUrl } = await zoomSdk.getMeetingJoinUrl();
const { participants } = await zoomSdk.getMeetingParticipants();
// [{ participantId, participantUUID, screenName, role }]
const recording = await zoomSdk.getRecordingContext();
// { cloudRecordingStatus, localRecordingStatus }
```

The topic comes from `meetingTopic`, the attendance list from each participant's `screenName` and `role`, and the link from `joinUrl`. Recording status is reported in two fields, one for cloud and one for local recording. The meeting's UUID has its own method, apart from `meetingID`.